**Why bother sorting Claude Academy enrollments if I'm writing them all to a database anyway?**

*Order seems irrelevant for a bulk load.*

The order pays off on the next run. With `order_by="updated_at"` and `order="asc"`, the Admin API begins with the enrollment that changed longest ago and moves toward the most recent change. The last enrollment you read then marks your place: a later run can start there and read only what changed.

```python
client = anthropic.Anthropic()

enrollments = client.organization.academy.enrollments.list(
    order_by="updated_at", order="asc", limit=1000
)
```

This Python call needs an Enterprise Admin API key with the `read:academy` scope. The enrollments endpoint, which returns each member's record in each course, is for Claude Enterprise organizations without HIPAA readiness enabled.